"Is the automatic review even switched on for us?" asks a developer at a veterinary clinic chain. Her appointment-notes plugin has a new version with a bad result, and she wants her deploy script to look up the setting and decide whether to care.

Claude Platform's Plugins API cannot answer that question, because none of its fields shows whether content scanning is on. Her script should therefore assume the result matters. Any version whose content scan result is something other than `pass` or `warn` should be handled as blocked, unless she knows that scanning is off.

If she does know it is off, a scan normally blocks nothing, and she can go on with the version. The result is still stored, though. Should someone turn scanning on later, that stored result counts from then on.